A flower delivery service wants its agent to answer "where is my bouquet?" from the internal fulfillment system. The lookup code is finished, but the agent has not been told that the lookup exists or what input it takes.

In Claude Managed Agents (beta), that information goes in a custom tool declaration, an entry in the agent's `tools` for a tool that the developer's own code runs. The entry has `type` set to `"custom"`, a `name`, a `description` and an `input_schema`:

```json
{
  "type": "custom",
  "name": "get_order_status",
  "description": "Look up an order in the internal fulfillment system by order ID.",
  "input_schema": {
    "type": "object",
    "properties": {
      "order_id": { "type": "string", "description": "The order ID" }
    },
    "required": ["order_id"]
  }
}
```

Here the schema requires one string, `order_id`. When a self-hosted sandbox worker serves the tool, the tool it registers must also be named `get_order_status`.